**I'm new to agent loops. When I put a limit on a Claude task, does the model know about it?**

That depends on the kind of limit, and there are two. A stop is enforced from outside the model, by your code or by the Claude API, and the model can't see it. A task timeout in your application is an example: it ends the task without the model having had any warning. A signal is a count the model can see and pace itself to, such as the elapsed time shown in the conversation. Nothing enforces a signal. So a stop is binding but invisible, and a signal is visible but not binding.